Claude Fable 5.2, like Claude Opus 5.6, Claude Sonnet 5.6 and Claude Haiku 5.5, accepts both text and images as input and returns text as output. These four make up the latest lineup of Claude, Anthropic's family of large language models. Two further capabilities are common to every current model in the family: multilingual capabilities and tool use.